**Stale handlers and scene reloads in Unity apps using the Zoom Video SDK**

Reloading a scene is a moment when Unity code that uses the Zoom Video SDK should guard against stale event handlers. Handlers should also be bound and unbound during the scene lifecycle. The advice applies to subscriptions such as this one, which attaches a handler to the session-join event:

```csharp
zoomSdk.OnSessionJoin += HandleSessionJoin;
```

Both recommendations come from the Zoom plugin for Claude, at `partner-built/zoom-plugin` in anthropics/knowledge-work-plugins, where they accompany the video-sdk skill's Unity Session Join Pattern.